`anthropic-workspace-id` is a request header for credentials that are valid in more than one Claude Platform workspace. It picks which of those workspaces a Messages API request goes through. A Developer API key for one workspace works differently, since the key's scope already sets the workspace. Companies offering Enterprise Frontier Safeguards (EFS) to customers need to get this choice right, because a request through the wrong workspace can succeed without EFS.